Nadia, a policy researcher, wants to read what Claude has saved about her before starting a new project. Her account has the legacy memory experience, identified by Memory in Settings > Capabilities or a "Generate memory from chat history" setting in the updated layout.

To view saved memory, she goes to Settings > Your Claude and selects "Open" or "Manage" next to Claude's memory. In the older Settings layout, the path is Settings > Capabilities, then "View and manage memory."

One thing won't appear there. Nadia also uses Claude Duet, and its working notes aren't part of this view of saved memory. If she wants those notes removed, she does it by deleting her Claude Duet data.